**The `idp_hint=claude` parameter**

`idp_hint=claude` is a request parameter that Claude sends to an MCP connector's authorization server when a person chooses to sign in with Claude. It is part of the beta feature that adds Claude as a sign-in option for remote connectors with a Verified listing. The parameter marks the request as coming from someone who picked their Claude account. Because signing in with Claude is a Beta Service, its endpoints, parameters, and behavior can change.

```
idp_hint=claude
```